**Decision guide: controlling the starting model for Claude apps gateway developers**

Developers who sign in to a Claude apps gateway through `/login` start on Opus, as on Claude Enterprise plans. Before Claude Code v2.1.352 that means Opus 4.7. From v2.1.352 it means the newest Opus the gateway offers, with the `sonnet` alias using the newest Sonnet. What the gateway offers depends largely on the `models` block, the admin-curated model list in `gateway.yaml`.

**You want to approve each version yourself.** List Opus in `models` by its built-in ID. Developers get the newest one listed, counting from Opus 4.7, and Sonnet works the same way from Sonnet 4.6. Put newer versions above older ones, since Claude Code can otherwise skip them.

**You want versions to follow gateway upgrades.** List no Opus and keep `auto_include_builtin_models` on. Developers can then move to newer versions as you upgrade. Opus 5.6 and Sonnet 5.6 are exceptions that still need their own entries.

**You don't offer Opus.** When the gateway offers no Opus at all, developers start on Sonnet.

**You need fixed versions or custom IDs.** Set two environment variables in the developers' managed settings:

```json
{
  "env": {
    "ANTHROPIC_DEFAULT_OPUS_MODEL": "claude-opus-4-7",
    "ANTHROPIC_DEFAULT_SONNET_MODEL": "claude-sonnet-4-6"
  }
}
```

This keeps developers on Opus 4.7 and Sonnet 4.6.

Whichever option you choose, a default model, a policy or an upstream's `models` list can also change which model a developer gets. Check before developers update Claude Code that policies and the provider account allow the newest Opus and Sonnet on offer, and pin versions if they don't, because requests can fail otherwise.